**Q: I came across a testdino folder in Anthropic's community plugins repo. What is it?**

That folder holds the README for TestDino Plugins, at `testdino/README.md` in the anthropics/claude-plugins-community GitHub repository. TestDino Plugins is the set of official plugins and integrations for TestDino (app.testdino.com). It connects Playwright, CI/CD and AI coding agents to a team's test data through the TestDino MCP server, a remote service that MCP-compatible agents connect to. Users can then inspect runs, debug flaky tests and manage manual testing in natural language. The README shows an MIT license.

The anthropics/claude-plugins-community repository itself is deprecated and will be archived and then deleted. Its notice directs users to claude.ai/plugins instead.